**Decision guide: choosing a skill for presenting numbers in a Blazor app**

DevExpress Blazor Components is a Claude marketplace plugin, listed under Engineering and Code, whose skills span AI Chat, charts, gauges, Grid, Treelist, Pivot Table, Scheduler, Combo Box, Ribbon and Toolbar. Three of those areas overlap for anyone who has to show figures visually or analytically, and the questions below separate them.

**Is the goal a common chart type?** Choose `devexpress-blazor-charts`. This skill generates and configures DxChart, DxPieChart and DxPolarChart, the DevExpress Blazor Charts components. The types it covers are line, bar, area, pie, donut, scatter, bubble and financial, and it also addresses data binding, axes, series and labels.

**Is the goal a dashboard with gauges or range selection?** Choose `devexpress-blazor-gauges`. Its name is narrower than its scope, since it generates and configures several DevExpress Blazor visualization components, including DxBarGauge, DxRangeSelector, DxSankey, DxSparkline and DxMap. A request involving DxSparkline or DxMap therefore belongs with the gauges skill, even though neither name mentions a gauge.

**Is the goal cross-tab analysis?** Choose `devexpress-blazor-pivot-table`. It builds and configures DxPivotTable, the DevExpress Blazor Pivot Table, which is an interactive pivot grid. The skill fits pivot-style aggregation by row and column, with sum, count and average among the available aggregations.

As a quick check, a donut chart points to the charts skill, DxBarGauge points to the gauges skill, and totals summed across rows and columns point to the pivot table skill.